During a planning call, someone at a language-exam grading tool asks, "Once the testing center hosts the bucket, what will they be able to look at?" Nobody on the call knows, and the developer was about to start the connection.

The question should be answered first. In Enterprise Frontier Safeguards (EFS) on Claude Platform, a customer can hold their own Amazon S3 or Google Cloud Storage bucket, and the platform organization should read Anthropic's explanation of what the customer can see before it connects that bucket. This applies whether the connection is made in the Claude Console or with the Admin API.

The developer pauses, reads it, and shares it with the team. Because EFS is in beta, the team also talks to its Anthropic account team before attaching the testing center's bucket.